**Q: My extracted entities look fine when I skim them, but I can't tell my team "it looks fine". How do I put a number on the quality of a Claude-built knowledge graph?**

Score the extraction against a gold set, a reference set of correct answers. The Claude Cookbook guide "Knowledge graph construction with Claude" does this with precision and recall. Precision is the share of extracted items that are correct, and recall is the share of gold items that the extraction found. Alongside that measurement, the guide has you reason about the cost/quality tradeoff between Haiku and Sonnet. Its Python setup names them as `claude-haiku-5-5`, used for extraction, and `claude-sonnet-5-5`, used for entity resolution and summarization.